Developers who want to build on stable APIs instead of beta ones gained three more options in a single Anthropic changelog announcement. Anthropic moved three offerings out of beta together and told developers, "you can build on all three as stable APIs." The three named in that announcement are the Files API, the Skills API, and Enterprise user management.